**Q: MCP server author here. Does Claude Code strip extra members from a tool's `_meta.ui` before a TypeScript Agent SDK app sees it? What exactly does it validate?**

Extra members survive as long as the object passes validation. Claude Code forwards `ui` unchanged, including members other than `resourceUri` and `visibility`, when all three checks pass:

- `resourceUri` is absent or is a string that starts with `ui://`.
- `visibility` is absent or lists only `"model"` and `"app"`.
- The whole object is at most 4,096 characters when serialized as JSON.

One failed check affects the entire object. The application then receives at most a `ui` whose only member is a `visibility` array, containing the `"model"` and `"app"` entries your server listed. Apps read this on the `tools` entries of `McpServerStatus`, where `_meta` requires Agent SDK v0.3.280 or later.